Claude Fable 5.2 and Claude Mythos 5.2 keep a conversation's earlier reasoning when it is switched to them from most models on the Claude API. A switch between Claude Fable 5.2 and Claude Mythos 5.2 also keeps it. There are two named exceptions: if the conversation arrives from Claude Opus 5.6 or Claude Sonnet 5.6, the earlier reasoning is dropped.